To spare users any waiting when a long Claude conversation has to be compressed into a summary, a Python application can produce that summary, known as session memory, on a background thread. The Claude Cookbook's January 2026 recipe on session memory compaction calls this technique instant compaction. It is one of two options there, the other being traditional compaction, and the recipe treats the decision between them as depending on what the application needs.